**The question to ask a customer you can't bill**

"How does your organization pay for its Claude API usage?" An app developer has to put that question to the customer, because the developer has no view of the organization's status. The answer matters in Claude Platform OAuth linked billing (beta), where an organization can be billed only if it pays Anthropic directly. Linking doesn't always screen this out: some organizations billed through a cloud marketplace get through it. Afterwards, any request billed to them fails with `403 user_profile_not_billable`.